**If I tag Claude in one of our Slack channels, is it logging into things as me?**

No. With Claude Tag, which is Claude working inside your team's Slack, the place where you message Claude decides whose tools and accounts it uses. In a channel, Claude acts with the connections that an organization admin set for that channel, and the work is attributed to the agent's own accounts instead of yours. The one case where your accounts come into play in a channel is when you allow Claude to use your personal connectors for a task of your own. Channels are the best fit for shared work that the team should see.